Interns at an architecture studio may use the agents' shared memory store, apart from one portion holding notes on an unannounced design. The studio's own authorization service, connected to self-hosted Claude Managed Agents, has a rule that denies just that portion. A rollback to 0.18.0 is scheduled for Friday.

That rule won't come into play on the old release. Releases 0.18.0 and earlier ask a custom authorization service about a whole resource, such as a memory store, and never about its parts. A denial written for one part is never asked about.

When rules deny only a part of a resource, deny the whole resource before rolling back. Ahead of Friday, the studio changes its rule so that interns are denied the entire memory store.